**One switch, two deployments of a recipe-costing bot**

A catering-software company runs its menu-costing assistant on the Claude API and on Amazon Bedrock (bedrock-runtime). It wants old turns condensed while chefs keep typing, and asks what must be switched on. The feature is background compaction (beta, select models), where the summary request runs alongside the live conversation. It requires a single beta header, `compact-2026-09-04`.

With the Python SDK on the Claude API, the name goes in `betas`. Here `client` is `anthropic.Anthropic()` and `history` is the message list:

```python
summary = client.beta.messages.create(
    model="claude-opus-5-6",
    max_tokens=16000,
    betas=["compact-2026-09-04"],
    messages=history.copy(),
    compaction={"type": "summarize"},
)
```

Running that call in a worker thread keeps the chat moving. The bedrock-runtime deployment differs: background compaction is available there through the InvokeModel API, and the same beta is sent in the request body.